The search-strategies reference of the cowork-plugin-customizer skill, in Anthropic's knowledge-work-plugins repository, lists workspace/project IDs first among the organization values to find during plugin customization. It offers no quoted keyword query for them. Instead it suggests searching for existing integrations or bookmarked links, and looking for admin or setup documentation.